**Finding bytes billed and the query plan in BigQuery**

How many bytes a BigQuery query processed and how many were billed appear as `totalBytesProcessed` and `totalBytesBilled` once the query job has finished. Next to them are `cacheHit`, `totalSlotMs` and `numDmlAffectedRows`, plus a stage breakdown named `queryPlan`. According to the endpoint reference in the bigquery-api skill of claude-tag-plugins, these values for a finished query job are all found in one place, the job's `statistics.query` object.